`agent.query` is the root of the OpenTelemetry trace for a Claude for M365 user turn, and `agent.stream` and `agent.compaction` are its children. `agent.tool_execution` sits under `agent.stream`, or directly under `agent.query` when the tool starts after its model call has ended. With `agent.subagent_stream` and `file.upload`, these make up the six span types that one turn can produce at most.